Recommending a saving that depends on a feature the project cannot use helps no one, and Claude features differ in availability depending on where the model is called. A cost audit avoids this by asking up front whether the code runs against Bedrock, Vertex, Foundry, Claude Platform on AWS, Claude Models on Google Cloud (Anthropic managed), or the first-party Anthropic API. The answer, the target platform, is recorded as part of the audit's scope.